**Does the Claude app need a recent Android release?**

*My spare phone is stuck on Android 8. I assumed Claude's app only runs on the newest Android versions, so I haven't bothered trying. Am I out of luck?*

The version itself won't stop you. Claude for Android supports Android 8.0 Oreo and above, so a phone on Android 8.0 meets the version requirement, while anything older than 8.0 Oreo does not. To try it, search the Play Store for "Claude by Anthropic" and click "Install" on the listing. The Android version is only one condition, though. If the app still doesn't appear, you may be in an unsupported region or using an unsupported device.